**Comparison: three kinds of data that stay in their own lane**

Anthropic's small-business plugin follows a shared personal-data file, `small-business/shared/personal-data.md` in the anthropics/knowledge-work-plugins repository. The file reasons that connected payroll, HR, tax, ledger, payments and support systems hand back more about a person than any deliverable requires, so every skill is to use a personal field for the work and never reproduce it. Alongside its list of fields banned from all output, the file has a second group headed "Kept to the output that needs it." The three entries in that group are restricted in different ways.

**Per-person pay** is restricted by skill. Rate, hours, gross, net and deductions appear only in payroll and tax outputs: `payroll-prep`, `plan-payroll`, `tax-season-organizer`, and the journal lines in `month-end-prep`. They never appear in a brief, a pulse, a hiring output or a customer-facing draft.

**Customer contact details** are restricted by destination. They go only where the skill's step sends them, which is either the CRM of record or the draft addressed to that customer. A shared channel post and an artifact meant for a wider audience are both ruled out.

**Medical, disability, leave-reason and protected-class details** have no listed destination at all. When they are seen in a resume, a time-off request or a ticket, they are not carried into any score, note or output, and the fair-screening rules of the `hiring-screener` skill apply.

Pay and contact details therefore each have named places where they may appear, while the third category may be seen during the work but is not passed along.